Tidying an online auction site's request code, a developer spots `anthropic-version` in one file and `anthropic_version` in another, assumes a typo, and prepares a find-and-replace.

Both spellings are correct, and merging them would be a mistake. They belong to the two Claude offerings on Google Cloud, which carry the API version in different parts of the request.

| Offering | Name | Where it goes |
| --- | --- | --- |
| Claude Models on Google Cloud (Anthropic managed) | `anthropic-version` | Request header |
| Claude Models on Google Cloud (Google managed) | `anthropic_version` | Request body |

The Anthropic managed offering follows the Claude API request format, so the version travels as a hyphenated header. Requests to the Google managed offering, which go to Agent Platform prediction endpoints, put the underscored field in the body. The developer keeps each spelling in the file that calls the matching offering.